**Answering an MCP task's question without a terminal**

An MCP task is a long job that a Model Context Protocol (MCP) server runs itself, and it can ask you for input. A terminal session is the recommended place for tasks that ask questions, except a claude.ai connector's task in the desktop app, but two other cases let you answer. In the VS Code extension, a form can open on Claude Code v2.1.346 or later. In the desktop app, a prompt can open if the task asks while Claude is still replying to your message.